A regulatory affairs associate has two jobs this week: pull the important findings out of a stack of scientific papers, then draft a study report. Bluenote, a company that builds life sciences agents with Claude, has a separate agent type for each, as described in Anthropic's case study. For the reading, Bluenote's document processing agents extract key information from scientific documents in minutes instead of hours. They scan hundreds of pages to identify critical data points, research findings and regulatory requirements. For the writing, Bluenote's technical documentation agents create regulatory documents with proper citations. Their outputs include study reports, validation documentation and compliance forms, the materials needed throughout the drug and device development process.